**An orchestrator-down alert that fires after 5 minutes and never clears**

Two setup mistakes cause this in a Claude Code self-hosted environment with on-demand runners (public beta, Team and Enterprise plans). One is keeping the `{namespace="claude-runners"}` matcher when your scrape targets carry no `namespace` label; delete the matcher in that case. The other is loading the rule on a Prometheus server that never scrapes the orchestrator, the process that starts runners on demand; omit it there. The rule in question is `ClaudeOrchestratorAbsent`. It also expects the orchestrator's real namespace in place of `claude-runners`, plus a separate copy for every additional namespace with an orchestrator.